**We're new to Claude Security, and our code is split between GitHub Enterprise Server and GitLab. How do we get both set up so they're watched continuously?**

Start by creating a project in Claude Security, Anthropic's vulnerability-scanning product, and then connect your repositories to it. There are two ways to connect. GitHub repositories, including those on GitHub Enterprise Server, connect through the Claude GitHub app. Repositories on GitLab and other Git providers connect with an access token from that provider. In your case you would use the app for the GitHub Enterprise Server repositories and a token for the GitLab ones. For each repository, you then choose the branch and the scope. These steps apply to the version that Anthropic released on October 21, 2026, in public beta for Claude Enterprise customers.